**The Rate limits page shows "Contact sales" and I can't request higher limits**

*On Claude Models on Google Cloud (Anthropic managed). I expected a request form in the Claude Console and got "Contact sales." Bug?*

That is the expected behavior for some organizations. The **Request higher limits** form is unavailable if your organization has any one of these:

- HIPAA readiness enabled
- A zero data retention (ZDR) arrangement
- Customer-managed encryption keys (CMEK) turned on

The restriction shows up in one of two ways: the page displays **Contact sales**, or the form returns an error when you send the request. In either case, contact your Anthropic account representative or reach sales at https://claude.com/contact-sales. That route isn't reserved for these organizations. Those that can use the form may also go through their representative or sales.